Before building anything, the founder of a bookkeeping tool for freelancers wants to know what freelancers need at tax time and what drives their choices. She has no design to show yet, and counts alone would not tell her the reasons.

User interviews are the method that fits, according to the user-research skill in Anthropic's Design plugin, part of the knowledge-work-plugins repository on GitHub. The skill describes interviews as best for a deep understanding of needs and motivations, which is the kind of knowledge that she lacks. It gives a sample size of 5-8 participants and a time of 2-4 weeks.

Her plan is therefore to recruit between five and eight freelancers and to set aside two to four weeks. Usability testing has the same 5-8 sample in the skill, but it is meant for evaluating a specific design or flow, and she has neither.